**Why two people on one plan may see different versions of Claude**

One user may get chat and Claude Cowork in a single conversation while another user on the very same plan still sees them as separate options. On an Enterprise plan, the person's role is one more factor that can decide which version appears. The feature that differs between them is the unified Claude experience, whose access can vary from account to account.